One stateless container on Linux, with a PostgreSQL database behind it, is the architecture Anthropic describes for its self-hosted control plane for Claude Code. An organization managing Claude Code on Amazon Bedrock, Google Cloud, or Microsoft Foundry runs that container itself. The software deployed in this shape is the Claude apps gateway.